**Q: My manager says she shared a Claude project with me. Where do I find it?**

Look in two places. First, check your inbox: Claude sends an email notification when someone shares a project with you, telling you about the newly shared project and which permission level you were given ("Can view" or "Can edit"). Second, open the Projects section in Claude and go to the "Shared with you" tab, which lists the projects that other people have shared with you.

Project sharing is available for classic projects on Team and Enterprise plans when the organization has it enabled. A project made in the new version of projects (beta) is private to its creator and can't be shared.